`/claude-api build-eval` is a command of the `claude-api` skill that builds an eval for a Claude-powered application. An eval is a repeatable measurement of whether the app works. When the command is invoked, Claude runs an interview: it asks the user questions and works through the required sign-offs instead of summarizing the process. The intended result is a runnable eval that the user trusts. A document describing evals does not meet that goal.

```
/claude-api build-eval
```